The municipal library where Ingrid works has changed its opening hours, and its chatbot still quotes the old ones. She needs to see what material the bot learned from, correct the outdated entry and perhaps add a new page, and she wants to know which operations Claude has for that.

The library's bot is a Chatbase agent. In Chatbase, the material an agent is trained on is held as knowledge sources, which can be links, text or Q&A. The Chatbase MCP server gives Claude six tools for them:

```
chatbase_list_sources
chatbase_get_source
chatbase_get_sources_summary
chatbase_create_source
chatbase_update_source
chatbase_delete_source
```

Ingrid can ask Claude to edit the source with the old hours, add a new one, and retrain the agent. Removing a source is a delete, and delete is off by default in the Chatbase MCP server.